A food truck operator uploads a CSV from his accounting software and asks for a cash forecast. His file has headers such as "txn date" and separate debit and credit columns, and he worries that they will be misread.

The cash-flow-snapshot skill in Anthropic's Small Business plugin tells Claude to fuzzy-match column headers, which means accepting related names for the same field:

- date → transaction date → txn date
- amount → debit/credit
- type → category → account type

After matching, Claude is to show him the header row and confirm the mapping before computing anything. The skill's `gotchas.md` file says that column names differ across accounting exports and that rigid parsing fails silently. Its reasoning for the confirmation step is that "one question beats a silent wrong forecast."